"Transcript page too large" names the Compliance API 400 that can occur even when every parameter is valid. It comes from the local session messages endpoint, for a page of a very large session. Local sessions run on users' machines, while remote sessions run in the cloud. Do not resend the same request after this error. The usual causes of a 400 are different: the server rejected a parameter or a header, or the Compliance API is not enabled for the organization.